For models to keep their earlier thinking when model calls from self-hosted Claude Managed Agents go through your own model gateway, two parts of each Claude API request have to pass through it. One is a header and the other is a request field. Ahead of the server restart that applies the gateway settings, set up the gateway to pass along the entire `anthropic-beta` header together with the `thinking.block_binding` field.